Skipping the customer eligibility check is possible on Claude Platform under two conditions. Your end users have no way to send open-ended prompts and get open-ended output, and you hold the key and the safety data bucket yourself. You then use a single user profile (the API record that tells Anthropic which requests are your application's) for the whole application. Speak to your account team before trying this on any cloud platform, and count Claude Platform on AWS as one. This is the non-promptable path of Enterprise Frontier Safeguards (EFS), in beta for customer traffic.